Marisol bakes sourdough at home and has decided to sell it under her own name. Her to-do list is scattered: find a web address, see what services she might need, get a professional mailbox, and eventually look after an online shop. She already works through her plans in conversation with Claude and would like to handle these jobs in the same place.

The GoDaddy plugin is built for that mix of tasks. It is listed in the Claude marketplace on claude.com, and it lets users find domains, explore products, set up email and manage their GoDaddy store, all from chat. A domain is the name in a web address. To get the plugin, Marisol opens its page at https://claude.com/marketplace/plugins/godaddy and chooses "Add to Claude", which opens in a new tab.